**Sticky routing after a server-side retry**

Sticky routing decides where the turns after a server-side fallback go on Claude Platform: to the model that produced the answer. Server-side fallback is the form set up with the `fallbacks` field, either as a list of permitted fallback models or as `fallbacks: "default"`. When Claude Opus 5.6 declines a request and `claude-opus-5-5` from the list replies, sticky routing is what holds the conversation on `claude-opus-5-5`. Claude Haiku 5.5 has no server-side fallback, so a request it declines isn't passed to another model this way.